**Q: How is Claude supposed to look things up in the MCP spec when it uses the mcp-builder skill, and which parts matter most?**

The mcp-builder skill in Anthropic's anthropics/skills repository tells Claude to begin with the sitemap of the Model Context Protocol (MCP) site to find relevant pages, then fetch specific pages with a `.md` suffix to get them in markdown format:

```
https://modelcontextprotocol.io/sitemap.xml
https://modelcontextprotocol.io/specification/draft.md
```

The first URL is the sitemap, and the second is the skill's example of a page fetched as markdown. Three areas are named as key pages to review: the specification overview and architecture, the transport mechanisms (streamable HTTP and stdio), and the tool, resource and prompt definitions.